**Q: If we pick "programmatic access" for the MCP tunnel Helm chart, who ends up touching tokens and certificates? Does somebody on call have to renew certs?**

Nobody handles secrets by hand on that path. In the Anthropic Helm chart for MCP tunnels (research preview on Claude Platform), the setup component does the provisioning:

1. It exchanges the cluster's projected ServiceAccount token through your Workload Identity Federation rule.
2. It fetches the tunnel token.
3. It generates a CA and a server certificate.
4. It registers the CA with Anthropic.
5. It stores everything in a Kubernetes Secret.

Renewal is automated too. A CronJob runs daily and renews the server certificate as needed. Your part is creating the federation rule, scoped to `workspace:manage_tunnels`, and giving the chart its identifiers.